**Decision guide: which module of the Vertex AI course answers your question?**

The Claude Academy course "Claude with Google Cloud's Vertex AI" groups its lessons into modules. Four of them are matched below to the need that a developer might bring.

**You want to write better prompts.** Go to Prompt engineering techniques. Its lessons are on being clear and direct, being specific, giving a prompt structure with XML tags, and providing examples.

**You want Claude to work with tools.** Choose Tool use with Claude. The module teaches tool functions and tool schemas, how to handle message blocks, and how to send tool results. It continues with multi-turn conversations that involve tools and with using multiple tools. The batch tool, tools for structured data, the text edit tool and the web search tool each get a lesson.

**You are building a retrieval pipeline.** Retrieval Augmented Generation, abbreviated RAG, is the module to open. It begins with text chunking strategies and text embeddings, presents the full RAG flow and then implements it. Later lessons add BM25 lexical search, a multi-index RAG pipeline, reranking of results and contextual retrieval.

**You need a particular Claude capability.** Features of Claude handles extended thinking, image support, citations and prompt caching. Caching receives extra attention, since the module also has a lesson on the rules of prompt caching.

One pair is easy to confuse: the web search tool is taught under Tool use with Claude, while BM25 lexical search belongs to the RAG module.